Step 1 of the exam-forecast skill in the claude-for-legal law-student plugin is intake, and it consists of five questions. The skill asks which class is being forecast and how many past exams from this professor are available. It asks whether those exams come from the same course or from different courses by the same professor. It checks whether any are take-home, open-book or otherwise different in format from the typical format of the upcoming exam. It also asks for the syllabus of the current class.